A museum runs an audio-guide assistant on Claude Managed Agents, with a Java backend and a Ruby admin tool. After upgrading both SDKs for Claude API version `2026-10-21`, the developer finds that many small `Type` enums have vanished and wonders whether the requests themselves now look different.

They don't. In the C#, Go, Java, PHP, and Ruby SDKs, a required field that can hold only one value used to have its own enum with a single member. Such fields are now constants and those enum types are removed, while the JSON sent and read is identical. Nearly all are the `type` of a Managed Agents beta class.

The cleanup should skip optional fields, which keep their enum. Examples are the `type` of Java's `BetaManagedAgentsBashToolConfigParams`, of PHP's `Anthropic\Beta\Environments\BetaPackages`, and of Ruby's `Anthropic::Beta::BetaManagedAgentsGlobToolConfigParams`.